A build engineer, Marta, has a Claude Code extension that talks to her team's build service. She wants log output shown while it downloads, needs to upload a binary screenshot, has one endpoint that takes several minutes, and wants to inspect a redirect herself.

Claude Code 2.1.333 (November 30, 2026) added each piece for mods, the plugin code that makes `$` calls. `$.http.stream` reads a response body as it arrives, which suits the logs. `$.http.fetch` gained three things: `{ base64 }` request bodies, which carry the screenshot; `timeoutMs`, which can go up to ten minutes, for the slow endpoint; and `redirect: "manual"` for the redirect.

The ten-minute ceiling on `timeoutMs` is the limit Marta plans around, so a longer job needs a design other than one waiting fetch.